**The Test users list vanished when our Linked billing app went live. If an edit sends us back to review, do I have to rebuild it from scratch?**

You don't. The Claude Console only hides the list. From the moment you send a live app's change to review until Anthropic approves it, **Who can link** goes back to **Test users only**, and the **Test users** list returns with the people who were on it before. You can add and remove people during that time, which matters because only they can make new connections.

On approval, any eligible customer can link again and the Console hides the list once more. Linked billing is in beta, as part of Claude Platform OAuth. Apps of organizations with invoiced billing aren't reviewed.